After a merger, a media company is consolidating Slack workspaces, and the developer writing the migration runbook wants to know which steps would wipe the team's conversations with Claude.

Claude Tag session transcripts, which Claude Enterprise organizations read through the Compliance API's remote session endpoints, have no default retention period. Four events delete them:

* Removing the channel from Claude Tag, apart from what a channel removal leaves
* Deleting the channel in Slack
* Disconnecting the Slack workspace or Enterprise Grid
* Uninstalling the Slack app from a workspace

One similar-looking step is harmless to them: removing the organization-wide installation from an Enterprise Grid does not delete the transcripts.

The runbook should put an export step ahead of any channel removal or workspace disconnection, covering every transcript the company must keep. Deleted transcripts are not recoverable through the Compliance API.